**Our internal tool authenticates with an OAuth token. When it tries to sign out the colleague who handles user management, it gets a 403 about a "privileged member". What counts as privileged?**

That error is `cannot_sign_out_privileged_member` from the Claude API's Sign Out User endpoint (`POST /v1/organizations/users/{user_id}/sign_out`, in beta for Claude Enterprise organizations). It comes with HTTP `403` and means the OAuth token you used cannot sign out either of these:

- a membership admin
- a member whose roles grant owner, user management, or identity and access management

A colleague whose role grants user management belongs to the second group, so your tool's token is refused. The code is reported in `error.details.error_code` of the response body.